Checking which terms a contract defines and which it leaves undefined is covered by three tools in a Claude marketplace plugin. For defined terms the tool is `get_list_of_defined_terms`. For undefined terms there are two, `get_list_of_undefined_terms` and `find_undefined_terms_in_this_text`. All three come with Definely, whose listing also names resolving definitions as one of the things its MCP server can do.